Batch prediction with Claude on Google Cloud's Agent Platform runs without EFS coverage, and so does traffic to any endpoint or model that the setup guide leaves unlisted. A team deciding which workloads are covered should check them against that guide, which comes from the Anthropic account team. These limits define the reach of Enterprise Frontier Safeguards (EFS), a beta offering.